Saving vertical space without hiding each entry's descriptor is the reason the S&P Global plugin's tear-sheet skill suggests splitting a prospect's relationships into two columns. Customers and Vendors sit at left, and Partners and Competitors sit at right. A second layout goal is making the payoff of the document stand out, which indented block-style bullets do for the suggested meeting questions. Both points appear in the formatting notes of the Sales / Business Development template, covering Key Relationships and Conversation Starters respectively.